Token counting and user profiles are both supported for Claude on Amazon Bedrock's `bedrock-runtime` endpoint, each for a limited set of models and each with a Bedrock-specific method. Token counting covers select models and is done by calling Amazon Bedrock's `CountTokens` API with an AWS SDK. User profiles apply to models that accept a user profile ID, and the ID is sent in the request body, not in a header.